**Are there any finished agents I can look at before writing my own with plugin-dev?**

Yes. The agent-development skill in the plugin-dev toolkit, found in the GitHub repository anthropics/claude-plugins-official, keeps two working example files in its `examples/` directory. The one you want is `complete-agent-examples.md`, which holds full agent examples for different use cases. An agent here means an autonomous subprocess in a Claude Code plugin, written as a Markdown file with YAML frontmatter. The second file, `agent-creation-prompt.md`, is a template for AI-assisted agent generation: you describe the agent you need in a prompt, receive a configuration back as JSON, and then convert that into the agent file format.